Some steps in an automated workflow should not be taken by an agent acting alone: sending a refund, publishing a page or accepting a label, for instance. One way through is for the agent to purchase a person's decision on that single bounded question. The exchange offering this is Countersignatory, available as a plugin in the Claude marketplace. Software there learns what the task costs at a published spot price, pays for it, and gets back the answer of a named human.